`cocounsel-legal` is a partner-built plugin for Claude for Legal, built by Thomson Reuters. It adds Westlaw Deep Research, which produces fully cited reports covering caselaw, statutes, regulations, Practical Law and secondary sources, across up to three U.S. jurisdictions per run. Using it requires a CoCounsel Legal subscription with the MCP connector enabled; an MCP connector is a server that wires Claude to an outside system. This connector uses OAuth.